Dana maintains code in anthropic-sdk-typescript that copies fields from a generated type by naming each one. She worries that the API spec will gain a field later, her list will miss it, and nobody will notice until a bug report arrives.

The repository's CLAUDE.md lists this among its common mistakes: hand-listing generated fields, where a missed member would cause a bug, with no tripwire. A tripwire is code that stops compiling when the spec changes the generated type without the hand-written list. With one in place, the mismatch shows up as a compile failure.

Where the check runs matters. Tripwires are enforced by `tsc` through `./scripts/lint`, not by the test runner, so a passing test run says nothing about them. Dana adds a tripwire beside her list and checks it with:

```sh
./scripts/lint
```